# Stop listing every machine by hand

Aiko's platform team creates new development machines every week, with names like `gpu3.tokyo.dev.example.com`. She keeps adding each name to the list of servers that Claude may run on, some of them twice with different capitalization.

That list is `sshHostAllowlist`, the key that allows hosts for SSH remote sessions in Claude Desktop on third-party (3P), version 1.40609.0 or later. Each entry is an exact hostname, an IP address or a `*.` wildcard, and one wildcard replaces all of her lines:

```json
{
  "sshHostAllowlist": ["*.dev.example.com"]
}
```

The entry matches `dev.example.com` itself and any subdomain of it at any depth. Matching is case-insensitive, so the duplicates can go, and it ignores a `user@` prefix, so `aiko@gpu3.tokyo.dev.example.com` matches too. Entries do not restrict the port. Because the wildcard covers the whole domain, Aiko uses it only if she trusts every host there.